A playlist builder for spin-class instructors asks Claude for twelve tracks at the right tempo. To get there, Claude pulls listening history, track details and tempo data, and the conversation fills with hundreds of records that nobody looks at again.

This follows from where tool results go. With standard tool use on the Claude API, each result is placed in Claude's context, even though most intermediate data is never needed again. Programmatic tool calling (PTC) routes results differently. Claude writes a script that runs in the code execution container, each tool result returns to that running script and not to Claude's context, and Claude receives only the script's final output.

With PTC, the track records stay inside the script, and the twelve chosen songs are what Claude reads.